The best accuracy-to-cost ratio for computer use on Claude Sonnet 4.6 and Claude Opus 4.6 comes at `medium`, so Anthropic suggests it as their default. Claude Opus 4.7 gets different advice: start at `high`, and choose `low` when the workload is high-throughput or cost-sensitive. These suggestions come from internal benchmarking and apply to the `computer_20251124` tool version, which needs a beta header. The values are levels of the `effort` setting.